An event planner already uses Claude to think through a conference schedule, but he still switches tabs to look up documents and then updates his task list by hand. He wonders whether Claude could do those steps too, or whether it can only talk about them.

Connectors, which link Claude to the applications he uses, can cover both reading and acting. From within a conversation, Claude can search his files, retrieve documents, analyze data, create new content, update records and execute tasks across connected applications. What is available depends on two things: the particular connector and the permissions he grants. Claude can take actions in a tool only where that connector allows it, so he should not assume that a connection which lets Claude search and read a service also lets it change anything there.